`ZOOM_ACCOUNT_ID`, `ZOOM_CLIENT_ID`, `ZOOM_CLIENT_SECRET` and `ZOOM_ACCESS_TOKEN` are the Server-to-Server (S2S) OAuth variables that the Zoom plugin's virtual-agent skill lists for Zoom Virtual Agent Knowledge Base API automation. `ZOOM_ACCOUNT_ID` is the account ID for the S2S OAuth app. `ZOOM_CLIENT_ID` is the S2S OAuth client ID, and `ZOOM_CLIENT_SECRET` is the matching client secret. `ZOOM_ACCESS_TOKEN` is a runtime bearer token and is short-lived. The partner-built plugin lives in Anthropic's knowledge-work-plugins repository.